**How far back does the cache break when leaving async tools?**

It depends on what changes. Rewriting tool results in a Claude Messages API conversation invalidates the prompt cache beginning at the earliest message you edit, and if responses include thinking blocks, the prefix check may fail. One step shares that prefix risk and costs the cache from the very beginning. It also requires deleting related `tool_addition` and `tool_removal` blocks, though old wait calls and results needn't be touched. That step is dropping the wait tool from `tools`, which only some fixes require.